The signing CA, meaning the certificate authority that issued the proxy's server certificate, must be registered with Anthropic for the particular MCP tunnel in use. This holds for MCP tunnels on Claude Platform (research preview), where Anthropic reaches your proxy over inner TLS. If the proxy logs `tls handshake failed`, Anthropic has rejected the certificate, and that registration is one of the points to check.